Halfway through a spoken conversation with Claude about weekend plans, a graduate student drifts into a tricky statistics question and wants a different model for it. Ending the conversation and starting over is unnecessary. In Claude's voice mode, tapping or clicking the model selector switches models during the conversation. The student chooses a model, such as Opus or Sonnet, without picking a specific generation of it. The choices follow the student's plan, and Claude Fable is not currently among them. The student shouldn't assume that the effort level picked earlier in text chat still applies, because voice mode can use a different one. If effort appears in the model selector while voice mode is active, it can be changed right there.